**Can I branch on `retry_status` alone to decide whether scripts survived? I'd like one simple check.**

No, because the cause and the thread matter too. In Claude Managed Agents (beta) with async tools, an `exhausted` error is a `session.error` event whose `retry_status` has the type `exhausted`. Many of these are stops, after which scripts stay open. Some aren't, and the server ends the thread's scripts and closes their calls. That happens when the error occurs because the thread isn't allowed to run or to use its model. It also happens on a subagent's thread when the Messages API can't accept an image, a document, a URL, or a file. On the primary thread, that content error is a stop.